# Troubleshooting Code sessions after Claude Desktop v19.56994.1

These entries cover changes in Claude Desktop v19.56994.1, released on 2026-12-22.

**The terminal and `!` commands don't work on a Windows 10 computer.**
Ask whether the computer showed a blue screen when Claude opened. The release changed startup for such Windows 10 computers: after a blue screen, Claude starts in another way, which makes a repeat less likely. In that startup mode, the Code tab's terminal and `!` commands don't work.

**An automatic update seems to be held up on Windows.**
A long job may be running in a local Code session. The release changed how Claude starts those jobs on Windows, so that automatic updates wait for them. An update would otherwise have ended the job.

**Claude resumed work on its own, and a step ran twice.**
This is crash recovery, which the release added for local Code sessions in third-party (3P) deployments. If the app crashes while Claude is working, Claude continues once the session is reopened. The step that the crash cut off may be repeated, and Claude uses the model provider without asking first.

**Claude replied in the middle of a job.**
In 3P deployments, the Code tab was improved so that Claude briefly answers a message sent while it works. Every such message adds one model call.

**A session appeared outside the main window.**
The same 3P improvement let a Code session open in a window of its own, and that window has its own sidebar and split view.